**`Unexpected content type: text/html` in `main.log` for a managed MCP server in Claude Desktop. Meaning?**

Claude Desktop's request received a web page with a success status where the MCP server's response should have been. You find the message on the `[error]` line with the server's name and the word `failed`, but the page itself isn't logged. It is either a block page from your network or a website that the entry's **URL** points to. Start by confirming that the **URL** is the MCP server's endpoint. If the URL is correct, ask your network team whether a firewall or secure web gateway blocks MCP traffic to that host, and have them allow it if so.